To work through the "Agents that remember" exercises from Code with Claude 2026, a participant needs the preview `ant` CLI, an agent, an environment and three seeded historical sessions. Running `source .bootstrap-vars` loads the IDs and sets the shell variables PATH, AGENT, ENV and HIST1/2/3. That file, the CLI copy at `./ant`, the three history sessions and the agent and environment (created fresh or reused) all come from one script, `scripts/bootstrap.sh`.